The `POST /webhooks/zoom` handler in the meeting dashboard example of the Zoom plugin for Claude (`anthropics/knowledge-work-plugins`) records each event that passes signature verification. It appends an entry to the meeting's `events` array holding the event type, an ISO timestamp and the payload. A `switch` on the event name then updates the meeting's state, and the handler finishes by responding with HTTP 200.

```javascript
meeting.events.push({
  type: event,
  timestamp: new Date().toISOString(),
  data: payload
});

switch (event) {
  // ...
}

res.status(200).send();
```